Written approval from the Institutional Review Board (IRB) should be in the investigator's hands prior to the beginning of a trial. It covers more than the protocol: the written informed consent form or forms and all other written information intended for participants are included too. This expectation is part of the Informed Consent Process instructions in the NIH/FDA clinical protocol template that Anthropic's anthropics/healthcare repository provides with its clinical-trial-protocol skill.